**What is `.until_done()` for on the Claude tool runner in Python, and where does the answer text end up?**

In the Anthropic Python SDK, `.until_done()` drives the beta tool runner's loop to completion and gives you the final message. The text lives in that message's `content` blocks, so filter for those whose `type` is `"text"`. Here `create_calendar_event` and `list_calendar_events` are your functions, decorated with `@beta_tool` to make them runnable tools:

```python
final_message = client.beta.messages.tool_runner(
    model="claude-opus-5-6",
    max_tokens=1024,
    tools=[create_calendar_event, list_calendar_events],
    messages=[
        {"role": "user", "content": "Check what I have on Monday, March 30, 2026."}
    ],
).until_done()

for block in final_message.content:
    if block.type == "text":
        print(block.text)
```

The functions themselves go in `tools`, alongside the usual `model`, `max_tokens` and `messages`.